A greeting card illustrator notices that forty of her Etsy listings have no occasion filled in, and a dozen art prints are sitting in the card category by mistake. Correcting them one by one would take her evening.

The `bulk-edit-attributes` skill, part of the Bulk Edit Listings for Etsy plugin in the Claude marketplace, handles both problems. It sets the category, colour, occasion or holiday on many Etsy listings at once. It is meant for a seller who wants to fill in attributes (descriptive fields such as colour or occasion) in bulk, or to move listings to another category. The change comes with a preview and approval, so the illustrator can check the new occasions and the corrected category and then approve them.